A person in the browser console of a self-hosted Claude Managed Agents server may see all environments yet none of a colleague's agents, sessions, vaults, memory stores, or skills. That view, limited to items made under one's own sign-in, belongs to the `developer` and `user` roles. A full view of the server is for administrators, and the API applies roles the same way.